Essay deadlines bunch up at the end of term, and a writing feedback tool for teachers sees its traffic spike on those evenings. The engineer planning a Claude trial with the OpenAI SDK looks for a special quota table covering `POST /v1/chat/completions`.

The numbers to consult are Anthropic's standard rate limits for the `/v1/messages` endpoint. Calls made through the OpenAI SDK compatibility layer follow those limits.

Much of the tool's existing throttling code can keep reading the same headers. The layer fully supports `retry-after`, `x-ratelimit-remaining-requests`, `x-ratelimit-remaining-tokens`, `x-ratelimit-reset-requests` and `x-ratelimit-reset-tokens`. Two names change: `x-ratelimit-limit-requests` and `x-ratelimit-limit-tokens` are not returned, and the limits appear in `x-ratelimit-requests` and `x-ratelimit-tokens` instead.